S&P - Deterministic Retrieval includes tools for financial and market data from S&P Global. Among the 22 tools in its Claude marketplace listing are `get_financial_statement_from_identifiers`, `get_financial_line_item_from_identifiers`, `get_segments_from_identifiers`, `get_prices_from_identifiers` and `get_capitalization_from_identifiers`. The plugin is built by Kensho, and its listing names financial analysis as one of the uses for which it is ideal.